An observatory's booking helper asks Claude to read an online comet ephemeris and check which telescopes are free. The first response requests both, yet the page's content is nowhere in it, and the developer is about to download the URL manually.

There's no need. When Claude calls `web_fetch` (a Claude API server tool, run by Anthropic) directly alongside a client tool that the app runs, the API returns at once with `stop_reason: "tool_use"` and defers the fetch. Send back the telescope function's `tool_result` alone in a user message, with the same `tools`. The fetch runs on that request.

In the continuation, the first block of `content` is the `web_fetch_tool_result`, whose `tool_use_id` matches the earlier `server_tool_use` `id`. Claude's newly generated text follows, and the response carries a fresh `stop_reason`, for example `end_turn`.